**Q: I'm brand new to Agent Skills and learn best by copying something tiny. What's the smallest header I can put in a SKILL.md?**

The smallest version has YAML frontmatter, the metadata block between two `---` lines, with only the two required fields:

```markdown
---
name: skill-name
description: A description of what this skill does and when to use it.
---
```

Replace `skill-name` with your own name, which must match the directory that contains `SKILL.md`. Replace the description with text that says what your skill does and when an agent should use it. You don't need `license`, `compatibility`, `metadata` or `allowed-tools`, since the Agent Skills format treats those fields as optional. Your instructions go in Markdown below the second `---` line.